**Q: I'm building a React Native app that embeds Zoom meetings. Does the Zoom plugin for Claude have anything for when things break?**

Yes. The Zoom plugin, which lives at `partner-built/zoom-plugin` in Anthropic's knowledge-work-plugins GitHub repository, is a Claude plugin for planning, building and debugging Zoom integrations. Among its files is a troubleshooting guide for the Zoom Meeting SDK on React Native, titled "Common Issues". That guide covers five problem areas: `joinMeeting` failing immediately, `startMeeting` failing, misuse of the provider and hook (`ZoomSDKProvider` and `useZoom()`), initialization issues specific to iOS, and a crash risk on Android tied to language values. Each area gets a short list of checks. The file's path inside the plugin is `skills/meeting-sdk/react-native/troubleshooting/common-issues.md`.